**When sign-out is not enabled for an organization**

Signing a member out through the Claude API is a beta capability for Claude Enterprise organizations, and it has to be enabled for the organization making the call. Where it is not, a request to the Sign Out User endpoint, `POST /v1/organizations/users/{user_id}/sign_out`, gets a `400` whose message states the required beta value. The `error_code` in that response is `organization_not_enrolled_in_beta`.